**Can a single Skill job span several API calls?**

*I always thought one Messages API request meant one finished answer. Is that still true when Claude runs an Agent Skill on something heavy?*

Not always. Agent Skills (folders of instructions, scripts and resources that Claude runs through the code execution tool) sometimes perform operations that need more than one request. In that case the Claude Messages API response can carry the stop reason `pause_turn`, which means the API paused a long-running Skill operation.

To let Claude continue, make another request that includes the paused response exactly as you received it. That request also needs the response's container ID, placed in the `container` object next to your Skills. If the ID is missing, the request gets a new container, and any files from earlier in the turn are lost.